**Q: One of our skills ships with several scripts and reference files. I assumed that activating it dumps all of them into the context together. Is that how Agent Skills works?**

Activation doesn't do that. Under progressive disclosure, the three-tier loading strategy used by agents compatible with Agent Skills, activating a skill loads the full `SKILL.md` body, which is tier 2. Scripts, references and assets make up tier 3, the resources, and they are loaded only when the skill's instructions reference them.

Even then the files don't arrive as a batch: the model loads them individually, as needed. There is also no fixed token figure for this tier. The catalog costs about 50-100 tokens per skill and the instructions are recommended to stay under 5000 tokens, but the cost of resources varies.